Matching on the SPIFFE ID alone leaves a gap in a Workload Identity Federation rule for the Claude API: the rule takes any JWT-SVID (signed workload token) for that ID, even one fetched for a relying party that has nothing to do with Anthropic. Closing the gap takes one value set in two places. Request it, for example `https://api.anthropic.com`, in spiffe-helper or the Workload API call, and always require that same value on the rule through the `audience` matcher.